A Claude API 400 error ending in ``but no `web_fetch` tool was provided`` arises when a resume request stops defining a server tool that is still waiting to run. It applies to turns where Claude called that Anthropic-run tool alongside client tools, which the application executes. The correct continuation reuses the original `tools` array and sends a user message with nothing in it except the client tools' outputs, each `tool_use` block answered by exactly one `tool_result` block.